A data-analysis product runs an agent in a sandbox for each customer, using that customer's own access token. The tokens expire within 1 hour, and the developer has been asking customers to return to the approval screen whenever work stops.

A refresh token solves this: it gets new access tokens without asking the customer again. Under Linked billing (the Claude API beta in which customers pay for Claude usage through their own Claude organization), a customer who is already linked can be given one in three steps:

1. In the Claude Console, turn on **Offline access** on the OAuth app's **Permissions** tab.
2. Have the customer approve again, with their existing user profile and without unlinking, asking for these scopes:

```
billing:attribution offline_access
```

3. Replace the stored connection ID with the new one that the code exchange returns.